**Q: Can't find our customer's 8D form. Can Claude for Manufacturing just use a standard one?**

Not as the basis for a template. Step 9 of the plugin's `onboarding` skill collects one real example of each of the five controlled documents and derives the template structure from that example, never from a generic version. The skill's reasoning is that a customer-required 8D has a contractual shape, and that "a plausible substitute is worse than an admitted gap." Setup does not stall over a missing example: any group in onboarding can be deferred, and a deferred group goes on the gaps list with the skills it limits named.